**First time building an eval for a Claude app. What should I check before kicking off the whole thing?**

Do a pilot run first: the full set if it's cheap, a handful of inputs if it isn't. Then open the result row the runner wrote, rather than trusting the number it printed. Confirm that `model`, `usage`, the trace file and any guardrail fields you chose are all present and non-trivial. A field that is missing or zero on the pilot row will be missing or zero on every case, and after the full run it usually can't be reconstructed. An empty `usage` now, for example, means no token data for any case. Keep fixing the runner until one row is complete.